A search specialist at a language school suspects that some Google queries are costing money and producing no sign-ups. He wants to find and exclude them, but he insists on approving the exclusions first.

The Windsor.ai for Paid Media plugin for Claude provides this command:

```
/search-terms
```

It finds Google Ads search terms that spend without converting, then pushes them as negative keywords after the user confirms. The confirmation is the condition for the change: nothing is pushed as a negative keyword until he agrees. The command concerns Google Ads search terms. For non-converting spend across all connected ad platforms, the same plugin has a separate command, `/wasted-spend`.